**Q: My team's kickoff notes are a mess, honestly, just half-sentences and ideas. Can anything in the Google Docs Skills plugin from Automations.app shape them into a real project brief, and what would the brief contain?**

Use google-docs-brief-builder, a skill in Google Docs Skills - Automations.app, which is a plugin in the Claude marketplace. It is described as turning rough notes into a Google Docs project brief. The listing names four elements of the resulting brief: testable outcomes, boundaries, owners and open decisions. Rough notes are the stated starting point, so messy kickoff material fits the description. The skill is one of 12 Google Docs skills in the plugin.